A hotel chain's concierge service has backends in several languages, and the team wants them all to fall back to plain requests when a conversation can't be stored. Copying one spelling across the codebases doesn't work.

The setting belongs to the SDK thread helper for message threads (beta header `message-threads-2026-08-12`). When a continue request still returns a 404 right after a replay, the setting makes the helper send the conversation without `thread`; otherwise the helper replays every turn.

The option's base name is `unsupported_request_behavior`. TypeScript, Java and PHP call it `unsupportedRequestBehavior`, while Go and C# call it `UnsupportedRequestBehavior`.

The value's base form is `continue_unthreaded`, with these variants:

- Ruby: `:continue_unthreaded`
- Java: `CONTINUE_UNTHREADED`
- C#: `ContinueUnthreaded`
- Go: `BetaMessageThreadUnsupportedRequestBehaviorContinueUnthreaded`

The team's Java service therefore sets `unsupportedRequestBehavior` to `CONTINUE_UNTHREADED` when creating the helper, and its C# service sets `UnsupportedRequestBehavior` to `ContinueUnthreaded`.